**Plugins assigned to groups (Claude Enterprise)**

A plugin assigned to a group is how Claude Enterprise plans give skills to only some users. The skills are bundled into a plugin, and that plugin is assigned to a group. Members of the group see the skills, and people outside it don't. This differs from provisioning a skill directly through Organization settings > Plugins & skills, which gives the skill to everyone in the organization.